**On Helm, do I just overwrite the existing CA Secret with my tunnel's new `ca.crt` and `ca.key`?**

No, create a second Secret under a new name. For a Claude Enterprise MCP tunnel with a certificate authority (CA) and key that you supplied, do this in each cluster, from the directory holding the files to deploy:

```bash
kubectl -n mcp-tunnel create secret generic <new-name> \
  --from-file=ca.crt --from-file=ca.key
```

Replace `mcp-tunnel` with your install's name if it differs. Next, look at `certificates.caSecret` in your Helm values and write down the name it holds now. Then change that value to the new Secret's name. The recorded name matters later: going back means pointing `certificates.caSecret` at it again, and the final cleanup deletes that old Secret.